**Q: Checking my understanding of the Sentry triage Managed Agents quickstart: the model itself never gets hold of the Sentry token. Correct?**

Correct. The Sentry triage quickstart in anthropics/claude-quickstarts stores its Sentry credential in an Anthropic vault as an `mcp_oauth` credential, keyed to the URL of Sentry's hosted MCP server, `https://mcp.sentry.dev/mcp`. Anthropic attaches that credential to the agent's connection to the server and refreshes it using the stored refresh token. Because the credential is injected on the connection, the sandbox where the session runs never holds a token, and the model never sees one. The agent simply calls the Sentry MCP tools over an already authenticated connection.